In a text adventure game, Claude narrates and uses tools to move the player, open doors or pick up items. The designer wants no more than one game action per turn, but many turns are pure conversation with a character and need no action at all.

On the Claude API, the fit is `tool_choice` with type `auto` plus `disable_parallel_tool_use` set to `true`. The `tool_choice` object governs how Claude uses tools, and `auto` is its default type. With this pairing, each response holds zero or one tool call:

```json
{"type": "auto", "disable_parallel_tool_use": true}
```

The cap stops Claude from opening a door and grabbing a key in the same response. Dialogue turns still work, because Claude remains free to reply in plain text without calling anything. Types `any` and `tool` would not suit the game, since with this flag they mean exactly one call.